Three random-looking strings stand between the Python server of a shipping-label classifier and a working customer approval. The developer knows that one is a hash of another but not the encoding.

Linked billing (Claude Platform OAuth, currently beta) uses PKCE: the code verifier is a random secret proving that your back end started the approval, and the code challenge is made from it. Python's standard library builds all three values:

```python
import base64
import hashlib
import secrets

state = secrets.token_urlsafe(32)
code_verifier = secrets.token_urlsafe(64)
code_challenge = base64.urlsafe_b64encode(
    hashlib.sha256(code_verifier.encode()).digest()
).rstrip(b"=").decode()
```

The challenge is the verifier's SHA-256 digest in URL-safe base64 with the trailing `=` padding removed. Send `state` and `code_challenge` in the pushed authorization request to `auth.claude.com`, with `code_challenge_method` set to `S256`. Store `state` and `code_verifier` on your back end, tied to the browser session and the customer's record.